**My program writes user messages to Claude Code over stdin as streaming JSON. Can I get an acknowledgment for them on stdout?**

Pass `--replay-user-messages`. Claude Code then re-emits user messages from stdin back on stdout so that your program can treat them as acknowledgments. It replays most user messages, not all of them, so don't assume every input gets an echo.

Both directions must use streaming JSON: the flag requires `--input-format stream-json` and `--output-format stream-json`.

```bash
claude -p --input-format stream-json --output-format stream-json --verbose --replay-user-messages
```